**Two screens, one session, mixed-up output**

Darnell's team watches the same agent session from a laptop app and a wall display. Each client asks for the output of a different running task, and now and then the display showed the test log where the build log belonged. He had been pairing replies with requests by their order of arrival.

The Claude Agent SDK for TypeScript labels these replies. Version 0.3.347 added `task_id` to the `get_task_output` control response, the reply to a request for a task's output. Its purpose is to let clients that share a session tell which task a reply is for.

Darnell drops the ordering logic. Each client reads `task_id` from the response, compares it with the tasks that it is showing and routes the output to the matching panel. This requires 0.3.347 or newer.